A clinical operations manager wants to read only the part of a draft that covers assessments and statistics, while her director asks for the whole text in one piece. Both need to know which file to open.

The clinical-trial-protocol-skill in Anthropic's life-sciences repository writes protocol text to markdown files in its `waypoints/` directory, where it saves its work:

```
waypoints/
├── 02_protocol_foundation.md            # Protocol sections 1-6 (Step 2)
├── 03_protocol_intervention.md          # Protocol sections 7-8 (Step 3)
├── 04_protocol_operations.md            # Protocol sections 9-12 (Step 4)
├── 02_protocol_draft.md                 # Complete protocol (concatenated in Step 4)
```

The manager opens `04_protocol_operations.md`, since sections 9-12 cover assessments, statistics and operations. The director opens `02_protocol_draft.md`. Despite the `02` in its name, that file holds the complete protocol and is concatenated in Step 4.